**My dashboard job reads `GET /v1/organizations/analytics/usage` fine. Will the same permission work when I add the cost endpoint?**

It won't, since each route has its own action. In the Usage and Cost Analytics API on Claude Platform on AWS, `ListAccountUsage` authorizes `GET /v1/organizations/analytics/usage`, and `ListAccountCost` authorizes `GET /v1/organizations/analytics/cost`. A job that calls both routes needs both actions:

```json
{
  "Effect": "Allow",
  "Action": [
    "aws-external-anthropic:ListAccountUsage",
    "aws-external-anthropic:ListAccountCost"
  ],
  "Resource": "*"
}
```

Keep the wildcard resource. Both actions are account-scoped, and specifying a workspace ARN on them has no effect.